For the first page of an equity research report, Anthropic's initiating-coverage skill asks for a financial summary spanning six years: the historical 2022A, 2023A and 2024A, and the projected 2025E, 2026E and 2027E. Six rows are pulled from the financial model's `Income Statement` tab, namely Revenue, Gross Profit, EBITDA, Net Income, EPS and FCF, and growth rates and margins accompany them. Task 5 of the skill, found in the equity-research plugin of the anthropics/financial-services repository, calls this Table 1, the Page 1 Summary Financials.